Your Anthropic account team handles access requests for self-hosted Claude Managed Agents. To ask for the product, contact that team. Your Claude Console organization may have been granted access already. In that case, sign in to the Claude Console at https://platform.claude.com and switch to the organization that holds the access.